When a workload's first token exchange works and a later one with the identical JWT is refused, open the authentication history page in the Claude Console at `platform.claude.com/keys/workload-identity?tab=history`. By default, Workload Identity Federation for the Claude API accepts an identity token carrying a `jti` claim only once, so each exchange needs a JWT that has not been used yet. The failure reason recorded there for a second presentation is `jti_reused`.